Playbook deviation board is an artifact, or interactive tool used in Claude, in the Claude for Legal gallery. It compares contracts with a company's standard terms, flags each clause that differs, and sends that clause to the person who approves exceptions. Tabular review, another artifact in the gallery, builds a table from a set of contracts. The table shows the terms the user asks about, such as severance or non-competes, with links to the exact language.